**Standards grounding for ELA in `k12-lesson-plan-creation`**

Standards grounding for an English language arts lesson follows "Step 2 — Ground in standards" in the SKILL.md file of `k12-lesson-plan-creation`, a skill included with Claude for Teachers. The procedure depends on whether the Learning Commons Knowledge Graph, a connector that gives Claude access to academic standards across all 50 states, is connected. If it is, Claude is told to use the ELA part of `references/learning-commons-kg.md`. If it is not, Claude proceeds from best knowledge and adds the disclaimer footer.